# Questions about credentials and names in `managedMcpServers`

These answers cover the Claude Code managed setting `managedMcpServers` (v2.1.259 or later), through which an administrator provides remote MCP servers to every user.

**Can I reuse an entry from a project `.mcp.json`?**
An HTTP or SSE entry has the same shape, optional `headers` and `oauth` members included, and goes under its server name:

```json
{
  "managedMcpServers": {
    "search": {
      "type": "http",
      "url": "https://search.example.com/mcp"
    }
  }
}
```

An entry that contains `command`, `args`, `env` or `headersHelper` can't be reused, because none of those four members is permitted.

**Can a header pull each user's token from an environment variable?**
No. Claude Code doesn't expand variables here, and an entry with `${VAR}` in any value is dropped. Write literal values.

**How does each person authenticate as themselves, then?**
Leave `headers` out, as in the example, and let every user sign in with OAuth.

**Is a literal header value hidden from users?**
It is hidden only in command output. `claude mcp get` lists header names with no values, and both it and `/mcp` reduce the URL to its host, for example `https://mcp.example.com/…`. The value itself can be read by anyone with read access to the machine's managed settings, and that includes the user. Only a credential issued for that entire audience belongs there.

**Which server names are valid?**
Names may use letters, numbers, hyphens and underscores, so `search` and `records_v2` pass while a name with a space or a dot fails. Separately, no key or value may contain control characters or invisible formatting characters.